**Where to find upgrade steps for a Go project moving to version 2**

A Go developer who wants to move a project up to version 2 of Anthropic's SDK will not find the instructions inside the SDK's repository, `anthropics/anthropic-sdk-go`, on its migration page. That page is only a pointer that sends readers elsewhere. The place to look is the Claude API docs, which host the document to follow for this upgrade: the Anthropic Go SDK migration guide.